**Predefined versus inline: the source of configuration**

Predefined and inline agents, the two kinds that can act as a subagent or run in a workflow in Claude Managed Agents (beta), get their configuration from different places. A predefined agent was created earlier and is listed in the `multiagent` block. It brings its own model, system prompt, tools, MCP servers and skills. An inline agent is never saved and is defined when the work is handed out. Its model, tools, MCP servers and skills are those of the agent that the session runs.